Running self-built dispatcher and sandbox images for Claude Managed Agents on Kubernetes takes two builds and one setting. Work from a checkout of `anthropics/anthropic-cli` at `sandboxes-v<version>`, with `TAG` set to that release's version, which is also the chart's version:

```sh
docker buildx build -f sandboxes/dispatcher/Dockerfile -t "REGISTRY/cma-dispatcher:$TAG" --push sandboxes
docker buildx build -t "REGISTRY/cma-sandbox:$TAG" --push sandboxes/image
```

The first command builds `cma-dispatcher` with `sandboxes` as its context, and the second builds `cma-sandbox` from `sandboxes/image`. The `cma-sandboxes` chart finds them once the registry is named in `image.registry`.